An application that hits a Claude API rate limit while running inference in the US gains no fresh allowance by resending the overflow with global routing. Both kinds of traffic draw on shared limits. The parameter involved is `inference_geo`, supported on Claude 4.6 and later models, whose only available values are `"us"` and `"global"`. It decides where inference runs and whether the 1.1x US-only price applies, but rate limits are currently shared across every geo.